Twelve graduate students share a lab compute server, each with a separate account. Their lab manager, Tomás, made a clickable shortcut that opens Claude Desktop on that server, but his test version contains his own login name, and he is about to post it to the group wiki.

His shortcut is a Claude Desktop SSH link (`claude://code/new`, v2.110.0 or later), which opens the page for starting a new Claude Code session on a remote machine. Its `ssh_host` parameter takes either `host` or `user@host`, written as in Desktop's **SSH host** field. In a link meant for several users, the username should be omitted so that each user logs in under their own account.

His personal link:

```text
claude://code/new?ssh_host=tomas@compute.example.com
```

The version for the wiki:

```text
claude://code/new?ssh_host=compute.example.com
```